# The three requests of express admin setup in Enterprise Managed Auth

Enterprise Managed Auth, available on Claude Team and Enterprise plans, connects an organization's users to an MCP connector without a per-user OAuth consent screen. Express admin setup is the optional, recommended way for a customer's administrator to register a trusted issuer of identity assertions (signed JWTs naming the user) from inside Claude. Claude makes three requests.

The first is an OAuth authorization request to the connector's authorization server, asking for the setup scope and protected with PKCE:

```http
GET /authorize?response_type=code
  &client_id=your-registered-client-id
  &redirect_uri=https://claude.ai/api/mcp/auth_callback
  &scope=ema_issuer:manage
  &resource=https://mcp.example.com
  &state=opaque-value
  &code_challenge=pkce-challenge&code_challenge_method=S256
```

Here `resource` names the MCP server, and `state` is an opaque value.

The second request trades the authorization code at the token endpoint. The reply has to tell Claude where the setup endpoint lives, in the field `ema_setup_endpoint`:

```json
{
  "access_token": "setup-access-token",
  "token_type": "Bearer",
  "expires_in": 300,
  "scope": "ema_issuer:manage",
  "ema_setup_endpoint": "https://auth.example.com/ema/trusted-issuer"
}
```

The third request delivers the issuer URL. Claude sends it a single time as a `PUT` and does not follow redirects. A server that accepts it answers `200 OK`, with its tenant ID (its own ID for the customer's workspace) as `aud_tenant` if it uses one:

```http
PUT /ema/trusted-issuer HTTP/1.1
Host: auth.example.com
Authorization: Bearer setup-access-token
Content-Type: application/json

{"ema_issuer": "https://identity.anthropic.com/issuers/<issuer-id>"}

HTTP/1.1 200 OK
Content-Type: application/json

{"aud_tenant": "your-tenant-id"}
```

The setup access token has no further job after that call. Claude spends it once and keeps no stored copy.